**Q: I turned on HTML previews for AskUserQuestion in the Claude Agent SDK. I assumed Claude would send a whole web page with its own stylesheet and scripts for each option. Is that right?**

No, what you receive is smaller than that. With this TypeScript option set:

```ts
toolConfig: { askUserQuestion: { previewFormat: "html" } }
```

Claude writes a styled `<div>` fragment into an option's `preview` field. `AskUserQuestion` is the tool Claude uses for clarifying questions, and the fragment shows what that option would look like.

Before your callback sees the preview, the Claude Agent SDK removes any `<script>` and `<style>` tags from it, so neither kind of tag reaches your app. The `ask-user-question-previews` demo in anthropics/claude-agent-sdk-demos additionally runs the HTML through DOMPurify in its React client when rendering it.